**Recognizing a vault in Claude API output**

An identifier such as `vlt_011CZkZDLs7fYzm1hXNPeRjv`, with its `vlt_` prefix, is the `id` of a vault, and the same object has `type` set to `"vault"`. A readable label like `"Example vault"` is found in `display_name`, and content like `{"environment": "production"}` in `metadata`. Timestamps such as `2026-03-15T10:00:00Z` fill `created_at` and `updated_at`. One more field, `archived_at`, holds null in the sample. This is the shape of a vault in the example response of List Vaults, the Claude API's beta endpoint `GET /v1/vaults`.